**Does null mean the user switched off searching old chats?**

We read `claude_user_settings_updated` events from the Compliance API, and our report currently shows "disabled" whenever `past_chat_search_enabled` has a null value.

That label is wrong. A `past_chat_search_enabled` update tracks the user's own setting that lets Claude search and reference their past chats, in the organization the event names. It is recorded when saved for one organization. `current_value` and `previous_value` are optional booleans or null.

A missing or null value means the user has neither on nor off stored for that organization, so a default applies. "No stored choice" would be a more accurate label. The stored value also doesn't prove availability, since the feature can stay unavailable in that organization regardless.